**Q: I'm writing BigQuery query results to a destination table. What happens by default if the table already has rows, and what are my options?**

By default the job fails. In a BigQuery query job configuration (`configuration.query` on `jobs.insert`), the `writeDisposition` field defaults to `WRITE_EMPTY`, which fails if the destination has data. The other two values are `WRITE_TRUNCATE` and `WRITE_APPEND`. A companion field, `createDisposition`, is either `CREATE_IF_NEEDED`, its default, or `CREATE_NEVER`. The bigquery-api skill in Anthropic's claude-tag-plugins repository shows these fields together like this:

```json
"destinationTable": {"projectId": "p", "datasetId": "d", "tableId": "t"},
"createDisposition": "CREATE_IF_NEEDED",
"writeDisposition": "WRITE_TRUNCATE"
```